**A value exceeds its length limit**

Send a parameter that is too long to `auth.claude.com` and the reply depends on the endpoint. In the Claude Platform OAuth beta, the token and PAR (pushed authorization request) endpoints answer in a nonstandard format, possibly not JSON, just as they do under rate limiting, in an outage, or for a `grant_type` they don't know. Revocation answers with only a status, `400`; fix the value and skip the retry. Neither case yields the normal body made of `error` and `error_description`.